**Q: Some of our agents run code we wrote, and others run code from outside contributors. How should we lay that out in self-hosted Claude Managed Agents?**

Use two deployments. Trusted and untrusted code are different trust levels, and each trust level in self-hosted Claude Managed Agents needs its own deployment, with its own database, server API key, and workers. Separate environments in a single deployment won't do it, because environments don't keep trust levels apart.

The same layout applies in two other cases. Each tenant gets its own deployment with those three separate pieces. Workers that reach systems only some callers may use also count as a distinct trust level and belong in their own deployment.